# Troubleshooting: a Claude Haiku agent on Claude Managed Agents costs more than expected

Claude Managed Agents handles prompt caching (the reuse of a previously sent prompt prefix) on its own. The causes below come from Anthropic's internal set of 79 scripted tasks run as Managed Agents sessions.

**Symptom: few requests on Claude Haiku 4.5 are cached.**
Check prompt size. Claude Haiku 4.5 needs at least 4,096 tokens to cache a prompt, while Claude Haiku 5.5 needs 512. In the task set, 80% of Claude Haiku 4.5's requests went uncached, all with prompts of about 4,100 tokens or fewer.

**Symptom: the upgrade to Claude Haiku 5.5 saved less than the price cut.**
Look for very long prompts. Prices per token fell by as much as 90% between the two models, but the task set's token cost fell about 75%. Roughly 5% of Claude Haiku 5.5's requests had prompts over 100,000 tokens, billed at higher long-context prices, and they made up 73% of the cost.

**Symptom: caching works but the benefit is small.**
Count requests per session. At a median of 4, most input arrived as tool results on request two or three and was read from cache once or twice. Pricing Claude Haiku 5.5's requests without caching gave only 1.7 times the cached cost.

**Symptom: a parallel test looks better than isolated sessions.**
Simultaneous attempts can share cache entries. Five side-by-side attempts per task did so in Anthropic's run, which lifted the factor to 1.9 on recorded counts from 1.7 with sessions priced separately.